**Q: I'd like to save each Claude response to a file, and sometimes hand it to code that expects a dict. Is there built-in support in Python?**

There is. The Anthropic Python SDK returns responses as Pydantic models, and they carry a helper method for each of your two needs. `to_json()` produces a JSON string, which you can write to your file. `to_dict()` produces a dictionary for the code that wants one.

```python
from anthropic import Anthropic

client = Anthropic()

message = client.messages.create(
    max_tokens=1024,
    messages=[{"role": "user", "content": "Hello, Claude"}],
    model="claude-opus-5-6",
)

json_str = message.to_json()  # JSON string
data = message.to_dict()      # dictionary
```

Both are called directly on the object that `client.messages.create()` returns.